**Searches and running time add up alongside tokens**

One hundred web searches contribute $1 to a Claude Managed Agents session's running total, given the rate of $10 USD per 1,000 searches. Ten hours of session running time contribute 80 cents, at $0.08 USD per hour. Model tokens join these, charged at each served model's list price. The sum is the figure that a session budget (a beta spend cap) is checked against, and Managed Agents calls it the session's list cost.